A user's most recent instructions may need to reach Claude exactly as written, even after a long conversation has been summarized. On the Claude API, one route is to pause after compaction and put those turns back in, which is how compaction at a token threshold (beta) handles it. The other route has the summary cover only the older turns, an option of compaction on demand (beta) called compaction that keeps recent turns.